A catering company's quote generator traces a step called `build_quote`, ends that span, and only afterwards asks Claude to word the offer. The developer wants one picture in which the Claude API work appears as part of building the quote.

Placement of the call decides this. With OpenTelemetry and the Anthropic PHP SDK, API spans join an application's own traces when the SDK is called from inside one of the application's spans (a span being a timed record of an operation). Three levels then nest: the application span holds the SDK span, and the SDK span holds the API span.

```php
$span = $tracer->spanBuilder('build_quote')->startSpan();
$scope = $span->activate();

try {
    // Anthropic PHP SDK call goes here.
} finally {
    $scope->detach();
    $span->end();
}
```

`$tracer` comes from `Globals::tracerProvider()->getTracer('my-service')`, using `OpenTelemetry\API\Globals`.